**Parsing question: Claude's tool-calling script has finished. Where in the JSON are its output and exit code, and how do I tie them to the right run?**

With programmatic tool calling on the Claude API (code execution tool `code_execution_20260120` or later), they sit one level down in a `code_execution_tool_result` block:

```json
{
  "type": "code_execution_tool_result",
  "tool_use_id": "srvtoolu_abc123",
  "content": {
    "type": "code_execution_result",
    "stdout": "Analysis complete. Top 5 customers identified from 847 total records.",
    "stderr": "",
    "return_code": 0,
    "content": []
  }
}
```

The nested `code_execution_result` puts whatever the code printed in `stdout`. Beside it are `stderr`, `return_code` (0 in this successful run) and `content`. For matching, use the outer block's `tool_use_id`. Its value is the ID of the `server_tool_use` block that held the script, `srvtoolu_abc123` here.